Someone who types a question into an application built on the Claude API expects the reply during that interaction, so the request should be sent synchronously even though a half-price route exists. On the cheaper route, results return asynchronously, and the 24 hours attached to it mark an expiry and are not a service-level agreement. The route in question is batch processing, which takes 50% off every token but suits jobs with no user waiting on them.